**What stops a cost-cutting loop from quietly making my Claude app worse, round after round?**

The quality-band gate, one of three adoption gates in an eval-driven cost-reduction search. It is judged on the held-out score, not on the split whose score picks each round's winners. A candidate, such as an effort cut or a model swap, must land within a named band of the incumbent, the configuration it would replace. State that band before the run. Choosing it after seeing results defeats the gate, since any drop could then be declared acceptable. A candidate inside the band must still pass the cost-margin and mechanism gates before you adopt it.